**A slow test suite that used to get cut off**

Dmitri works on a game engine whose integration tests take a long time. In early versions of Claude Code, the test command was killed before it finished. He got into the habit of running it himself in a second terminal and pasting the results back.

That workaround lost its purpose with Claude Code 2.0.19 (October 15, 2025). The release began automatically moving long-running bash commands to the background instead of killing them, so a slow command such as Dmitri's test run carried on.

The behavior was customizable through the `BASH_DEFAULT_TIMEOUT_MS` environment variable, which is the setting Dmitri should reach for if the default doesn't suit his suite. To confirm that his installation includes the change, he runs `claude --version` and looks for 2.0.19 or later.